**Why a call was refused without a safety verdict**

A platform engineer named Tomasz runs agents in Claude Code's auto mode through the TypeScript Agent SDK. One call was denied, and he wants to know whether the safety check ever judged it, and if not, why not.

Each denied tool use is described by an `SDKPermissionDenial` in the result message's `permission_denials` array. Its optional `auto_mode_unchecked` field says why auto mode denied the call without a verdict from its safety check. The field takes one of two values:

- `"no_check_in_session"`: the check doesn't run for the session.
- `"no_verdict"`: the check gave no verdict on this particular call.

The first value points Tomasz at the whole session, and the second points him at the single call. The field requires Agent SDK v0.3.337 or later, so he needs at least that release of `@anthropic-ai/claude-agent-sdk` to read it.